An office manager at a twelve-person architecture firm describes a proposed freelance draftsperson and wants a clean yes or no so she can send an offer today. The `worker-classification` skill, part of the employment-legal plugin in Anthropic's claude-for-legal repository on GitHub, does not jump straight to that answer. It contains what it calls a consequential-action gate. Before Claude gives a final "Proceed as IC / employee / agency / vendor" recommendation (IC meaning independent contractor), the skill instructs it to read the `## Who's using this` section of this configuration file:

```
~/.claude/plugins/config/claude-for-legal/employment-legal/CLAUDE.md
```

Claude checks the Role recorded there. If the Role is **Non-lawyer**, as it might be for the office manager, the gate applies, and she is asked about attorney review before any final recommendation is produced.